**Showing dashboard results to coworkers who lack data access**

Suppose you can query the company's warehouse and some teammates can't, yet they need the numbers on your Claude dashboard. One option serves them results through your connections, saved results included. The consequence is that every person the dashboard is shared with can view that data on your access, whatever their own permissions at the source, so review its contents beforehand. This option is live sharing, a Claude Data beta for people in your organization. Team plans have it enabled by default, and Enterprise plans have it disabled by default.